The 3-statement-model skill in Anthropic's anthropics/financial-services repository sets five checkpoints at which Claude confirms with the user. The first follows mapping the template's tabs and comes before any cells are touched. The second follows populating historicals, to confirm that values and periods match source data. The third comes after Income Statement projections, with subtotal checks run. The fourth and fifth come after the Balance Sheet and after the Cash Flow Statement. Claude is told not to populate the whole model end-to-end and present it complete.